A company that wants an AI support agent to act across its systems and tools, using the company's own internal knowledge, is the audience Anthropic addresses when it offers Claude for customer support. The pitch rests on the phrase "a more human touch," and Anthropic backs it by pointing to Claude's enhanced reasoning and human-like tone. This positioning appears on Anthropic's customer support solutions page.